**Q: Zoom Web SDK breakout rooms: what defensive checks should my code have?**

The breakout-rooms reference in the Zoom plugin for Claude (anthropics/knowledge-work-plugins) lists three best practices, each illustrated with Web SDK code:

1. **Check support before creating.** Confirm that breakout rooms are supported with `ZoomMtg.BreakoutRoom.getBreakoutRoomOptions`, then create them.
2. **Check a user's status before assigning.** Call `ZoomMtg.BreakoutRoom.getUserStatus`, because someone who is already in a room should be moved instead of assigned.
3. **Handle errors by the method that failed.** Branch on `error.method`, so that a failed room creation and a failed assignment produce different messages.

The first two are checks made before an action, and the third deals with a call that fails anyway.